An `encrypted_code_execution_result` differs from other code execution output in the field it provides: it has `encrypted_stdout` instead of `stdout`. In the Claude API, this result can appear within a `code_execution_tool_result` block. That block is possible when another tool in the request lists code execution in its `allowed_callers`, which `web_search_20260209` and later versions do by default.